**Does it matter which Claude Console workspace I'm in when I submit connectors for review?** I figured any workspace would do.

**Answer:** It matters: a request for connector sign-up review fails from anywhere except your organization's default workspace. Switch there, open the OAuth app's **Settings** tab, and click **Submit for review** under **Connectors**. The **Submit connectors for review** dialog box lets you pick as many as 10 connectors, and their servers must use this app's client ID. Click **Submit for review** to send it.

The Console might also let you submit connectors together with the app's own review. Be aware that some changes and data settings block or cancel a request. Sign-up from your connector is part of the Signing in with Claude beta.